**Argo CD shop here, and the nodes meant for our MCP tunnel are tainted. Do the Helm values even apply to us, and which ones matter?**

They apply. For the Claude Enterprise MCP tunnel stack, installs managed with Argo CD or `kubectl apply` follow the Helm instructions, except where there are instructions that name your tool specifically.

Tainted nodes involve two chart values. Set `tolerations` for the taints, and add `nodeSelector` to keep the pods on those nodes.

To read all the values that the chart offers, run `helm show values` with the chart's address, the same one used to install the chart. While editing `values.yaml`, don't repeat a key, because Helm keeps only the last block and gives no warning.